The sales director of a real-estate agency sent her developer two questions about the listing-writer plugin in Claude: who switched agents to a different build last week, and is anyone actually using the thing? He hoped that one report would cover both.

On Claude Enterprise, the answers come from two places. The events that the Plugins API emits are queried on the Compliance API Activity Feed. There, `claude_plugin_served_version_updated` marks a change in the version that members are served, and a write made through the Plugins API is attributed to the API key as an `api_actor` carrying its `apikey_` ID. Usage is a separate matter: the Analytics APIs report which plugins and skills members use, and how often. He queries the Activity Feed for the first question and the Analytics APIs for the second.